**Is there an off switch for dynamic filtering?**

I looked for something like a boolean on `web_search_20260209` and came up empty.

The switch is the `allowed_callers` field on the Claude API tool definition. Limit it to direct calls:

```json
{
  "type": "web_search_20260209",
  "name": "web_search",
  "allowed_callers": ["direct"]
}
```

Dynamic filtering in the `_20260209` and later web search and web fetch versions runs through an internal code execution step. Permitting only `"direct"` calls, where Claude invokes the tool itself, bypasses that step, so the filtering no longer happens.

The same setting is how these versions are used with Zero Data Retention (ZDR), which they don't qualify for by default. With web fetch, remember that publishers of the sites Claude retrieves might still retain parameters included in the URL.